# How to use the v3.1623.0 administrator settings in a third-party Claude Desktop deployment

Claude Desktop v3.1623.0 (2026-10-20) added or changed several keys for third-party (3P) deployments. Each step below is independent of the others.

1. **Choose a default Quick Entry shortcut.** Set `quickEntryDefaultShortcut` to the shortcut you want, or to `off` for none. The key reaches only users who have not picked their own shortcut in Settings.

2. **Slow the update pace if you want fewer versions.** With `releaseChannel` set to `staggered`, devices update to releases that Anthropic marks once they have fully rolled out on `stable`. The devices skip every release in between, and the cost is that fixes arrive later.

3. **Make connectors recognizable.** Remote and local `managedMcpServers` entries gained an optional `icon`. Supply a PNG or JPEG image encoded as a base64 `data:` URI, and keep the URI within 4,096 characters. Users see the image and can tell one connector from another.

4. **Revisit tool policies that had no effect.** The release made `builtinToolPolicy` accept every built-in tool name that Claude Code publishes. Entries for tools such as `CronCreate` or `LSP`, which earlier versions dropped, are now kept.

5. **Tell users about the restart before you push a profile.** The release changed one restart case: the app is running on a user's own saved configuration, and a device-management profile that sets more than the app-behavior keys applies for the first time. The restart dialog then appears right away. It no longer waits for the period in `relaunchEnforcementHours`.